**Q: Most of my Claude Code work happens in cloud sessions, so there's no local app for me to restart. How do I keep the advisor there once it's switched off in January 2027?**

Add the opt-in variable to your cloud environment's variables, with the value `1`, and then start a new session:

```
CLAUDE_CODE_ENABLE_DEPRECATED_ADVISOR=1
```

This keeps the deprecated advisor, the second model that Claude consults at key moments in a task, usable after its turn-off date. The variable requires Claude Code v2.1.353 or later.

If the cloud environment is a shared environment, the step is different: ask an Owner of your organization to add the variable.